**Deleting a classic project in Claude**

Deleting a classic project in the Claude app is permanent. Once a project is deleted, you can't restore it, and its chats, files, and project instructions can't be restored either. Project instructions are the directions that tell Claude how to behave and respond in every chat within that project. Classic projects are available to all users, including those with free accounts. If there is a chance that you'll want the project later, archive it instead.